An App Attest token for Claude is narrow in three ways. It expires after 1 hour, it is scoped to the workspace of the app integration (the app's registration in the Claude Console), and it allows only two operations: sending messages and counting tokens. Anthropic issues these tokens to devices whose app passes Apple's App Attest check, and the beta Claude for Foundation Models Swift package requests replacements as they expire.